Balancing detection rate against false positives is the reason to make the sensitivity of AI agent monitoring adjustable. In this approach, statistical methods pick out unusual patterns in agent behavior, and the anomalies they find are correlated across multiple metrics. Anthropic's Zero Trust for AI agents guide places this tunable statistical capability at its Enterprise tier of anomaly detection, one step above the threshold-based alerts of the Foundation tier.